**One Claude API call, two goals: answers that cite my documents and a JSON body that matches my schema. Doable?**

Not by turning both features on together. JSON outputs, the structured outputs feature that you enable with `output_config.format`, can't share a request with citations. The Claude API answers that combination with a 400 error.

The two features need different response shapes. Citations work by interleaving citation blocks with Claude's text, and that interleaving conflicts with the strict constraints of a JSON schema. Either remove `output_config.format` or leave citations disabled. If the real goal is structured data with a citation for each extracted value, Anthropic's guide "Get structured data with citations" covers that case.